No conclusion about a trademark's availability can be drawn until a knockout or full search covers TESS, Solve Intelligence, Descrybe, CourtListener, state registries, Madrid/WIPO and common law or unregistered-mark sources. When a triage reached none of them, its memo lists them as not hit and declares "No database search was run." The notice is part of the output format for `/ip-legal:clearance`, the first-pass skill in the IP Counsel plugin of Anthropic's claude-for-legal GitHub repository, and it appears only if no search took place.